Marisol runs the technical side of a small language school that teaches over Zoom. She wants a copy of every lesson's video and its written text on the school's own server, so that teachers can build review material from them, and she wonders where to start.

The Zoom plugin for Claude, a partner-built plugin in Anthropic's knowledge-work-plugins GitHub repository, has a use case for this called Recording & Transcription. It covers downloading Zoom cloud recordings and accessing the automated transcripts of meetings. The guide names two mechanisms: webhooks, which notify an app when something happens in Zoom, and the REST API, which the app calls to fetch files. The purposes it lists are archival, compliance, or further processing. Marisol's plan falls under archival and further processing, so this guide matches her task.